**Q: Much of our team works outside projects: Research, Cowork, Claude Code all over the place. Where can they tag that work with a cost code?**

Chat and session tags on Claude Enterprise, which attribute spend for work done outside a project, work on:

- **Chats outside projects** on web and desktop, including Research.
- **Cowork**, in the cloud or on your computer.
- **Claude Code** in the terminal, on the web, in VS Code (2.1.345 or later), in routines, and in the desktop Code tab.

In the desktop Code tab, sessions on your computer need Claude Desktop 19.9903.0 or later. An Owner also has to allow each tag on chats and sessions, since that's off by default.